A prompt that goes past 100,000 tokens is billed at $0.50 per million input tokens and $2.50 per million output tokens, while one at or below that length pays $0.10 and $0.50. Both rates are five times higher in the longer tier. This length-dependent schedule belongs to Claude Haiku 5.5 (`claude-haiku-5-5`), and it is why the model's price is listed as "from" $0.10 / $0.50.